`blocked`, as a `permission` in the Claude Desktop on 3P key `orgPluginSettings`, stops an `mcp_tool` hook's call to a server that the app serves itself, such as most servers in the org-plugins folder. The value `ask`, or no entry at all, can stop that call in SSH sessions, but in local sessions neither stops it on any plugin server. No value stops a hook's call to an SSH host's server or to a plugin server that Claude Code runs. When a hook is stopped, whatever it guards can still run.